**How to prepare an on-demand compaction request**

On-demand compaction (Claude API, beta `compact-2026-09-04`) returns a signed `compaction` block that summarizes a conversation's earlier messages. A valid request can be built from an ordinary request in five steps.

1. **Settle open tool calls.** Look at the last assistant turn in the messages to be summarized. If it is still waiting on a tool result, the API rejects the compaction request. Send the results first, then compact.

2. **Copy a request you already sent.** Reuse its `messages` exactly, with nothing added or trimmed. Keep the conversation's model and its `system`, `tools` and `thinking` settings.

3. **Remove the fields that compaction refuses.** Take out `output_config.format` and `stop_sequences`. Take out `tool_choice` when its type is `any` or `tool`. A compaction request carrying any of these is rejected.

4. **Remove the remaining task budget.** The field `output_config.task_budget.remaining` produces a 400 on a compaction request. It produces the same error on later requests that carry the `compaction` block, so the code that builds ordinary turns must stop sending it too.

5. **Add the compaction settings.** Include the `compaction` field, attach the beta header, and set `max_tokens` to 16,000 or more:

```json
{
  "compaction": {"type": "summarize"},
  "max_tokens": 16000
}
```

The fragment shows only what is added to the copied request. The figure changes for streamed requests at high effort settings: use 64,000 at `xhigh` effort, and use the model's output limit at `max` effort. Too small a value can cut the summary off, in which case the response has `stop_reason` `max_tokens` and no block.